**To run AlphaFold2 or Boltz-2 with Claude Science, do I have to own a GPU machine?**

Not for those two. Claude Science in Claude offers two routes.

The first is to connect your own compute with an NVIDIA GPU. Claude can then run AlphaFold2, Boltz-2, DiffDock-L, ESM-2, Borzoi, scGPT, and other models.

The second is a cloud GPU service's connector, a connector being what lets Claude use an outside service. Through it, Claude can run those six named models: AlphaFold2, Boltz-2, DiffDock-L, ESM-2, Borzoi, and scGPT. The cloud GPU service bills you for that use.